A status board at a biotech lab flags changed Claude extensions by comparing modification times and shows a green badge from each one's scan result. A scientist's newly saved build triggers no flag, and the badge stays green although that build is still being held back.

Both signals mislead here. In the Claude Enterprise Plugins API, a version saved in claude.ai or stored by Git synchronization might wait for its content scan when scanning is on. During that wait, the plugin object's `content_scan` does not describe the waiting version, and storing that version might leave the plugin's `updated_at` unchanged.

The board should read the version itself, which is normally the newest one, identified by the plugin's `latest_version_id`. The call needs an Enterprise Admin API key with `read:plugins`:

```
GET /v1/organizations/plugins/{plugin_id}/versions/{version}
```